**More room per conversation, with a cost to watch**

Moving from Claude Haiku 4.5, Claude Sonnet 4 or Claude Sonnet 4.5 to Claude Sonnet 5.6 lets a request hold more and a response run longer, since the context window and output limit both grow. A session with many turns may cost more, however. The reasoning that Claude Sonnet 5.6 produced in previous turns stays in the context and is charged as input on later Messages API requests. Estimates for lengthy agent runs or chats should include this retained thinking.